A 400 that appears after pointing a `computer_20251124` integration at Claude Opus 5.5 is expected on the Claude API or Google Cloud, where that model takes nothing but the computer toolset (`computer_toolset_20260801`). The same older tool is still accepted for Claude Opus 5.5 on Amazon Bedrock. Switching involves changes to both the request and the agent loop, and a model that takes old and new forms alike makes a good test bed: Claude Opus 5.